**What's the order of questions in the Zoom plugin's Video SDK triage intake?**

There are five steps. The Zoom plugin for Claude uses this intake reference, "Video SDK Triage Intake (What to Ask First)", when a Zoom Video SDK problem arrives with too little context, and it gathers information in this sequence:

1. Platform and UI choice.
2. Session basics.
3. Auth, meaning the signature/JWT.
4. Symptom bucket, the category that the problem falls into.
5. Logs plus a minimal repro, that is, minimal steps that reproduce the problem.

The first three steps establish how the app is set up, and the last two cover what is going wrong and the evidence for it.